**`ECONNREFUSED_SSRF` or a failed boot with a local collector**

When the Claude apps gateway starts normally but each telemetry export fails with `ECONNREFUSED_SSRF`, check for a `telemetry.forward_to` URL of the form `http://localhost:<port>`. Validation accepts it, and then the SSRF (server-side request forgery) guard refuses the traffic. Writing the address as `http://127.0.0.1:<port>` or `http://[::1]:<port>` fails earlier, stopping boot. Destinations must otherwise be `https://`; plain HTTP is permitted only for a collector on the gateway's own loopback interface. All three loopback forms need one variable in the gateway's environment: `CLAUDE_GATEWAY_ALLOW_LOOPBACK=1`.